On Monday morning an inside sales coordinator opens five requests for pricing. One is a PDF drawing package with "can you do this?" in the email body. Another is a spreadsheet of 40 line items with no drawings. The rest are a portal export with unfamiliar field order, a phone photo of a marked-up print, and a forwarded thread whose real requirement sits in the fourth message down. She needs them in a form the estimator can work from.

These are the cases that the intake form contract in the claude-for-manufacturing plugin is written to survive, because an RFQ (request for quote) arrives in no standard format. The intake form is the single consistent shape that all five collapse into. The `customer-inquiry-intake` skill emits the form and `quote-build` consumes it, so pricing starts from the same shape however the customer sent the request.